An organization that hosts its mailboxes on Exchange on-premises cannot use them with Claude's Outlook add-in, since Claude for Outlook needs Exchange Online through Microsoft 365. The client matters as well as the mailbox. Neither Outlook on Android nor Outlook on iOS is supported by Claude for Outlook, and the same is true of Outlook 2016 and 2019 in their perpetual or volume-licensed editions.